**Troubleshooting: the Claude API rejects the follow-up to a programmatic tool call (Go SDK)**

*Symptom.* Your Go program uses programmatic tool calling, meaning that a custom tool sets `AllowedCallers` on its `anthropic.ToolParam`. The first request succeeds and the response holds a pending call to your tool. You run the tool and send the result, and the API rejects that second request.

*Check the container id first.* The request that follows a pending call has to carry the container id, and the API rejects it when the id is missing. With the id in a string variable `id` (a response exposes it as `response.Container.ID`), set the `Container` field like this:

```go
Container: anthropic.MessageCreateParamsContainerUnion{OfString: anthropic.String(id)},
```

*Then check the user message.* The user message that answers the pending call must contain `tool_result` blocks and nothing else. If your loop adds a text block such as "Here is the data, please continue" beside the results, remove it.

*Confirm the setup.* A pending programmatic call arrives as a `ToolUseBlock` in the response content, so that is the type your loop should look for. The `Tools` slice should also declare the code execution tool beside the tool that sets `AllowedCallers`:

```go
{OfCodeExecutionTool20260120: &anthropic.CodeExecutionTool20260120Param{}},
```

*What is not the cause.* A missing beta header does not explain this failure. Programmatic tool calling in the Go SDK is a plain field on `ToolParam`, as are input examples, and neither one requires a beta header or a move to the beta namespace.